**If I close the terminal where I did my `ant` CLI admin work, is everything back to normal?**

Only partly. Closing it undoes the environment changes, because `unset ANTHROPIC_API_KEY` and `export ANTHROPIC_AUTH_TOKEN=...` applied to that one shell. To keep the shell open instead, unset `ANTHROPIC_AUTH_TOKEN` and set `ANTHROPIC_API_KEY` again if you use it.

The active profile, which commands use when they name no profile, works differently: all your shells share it. Signing in with `ant auth login --profile admin --admin` made `admin` active, so clients in other shells that use the active profile, such as `ant` itself, can run as an admin until you switch back. Reactivate the profile that was active before. If that was `default`:

```bash
ant profile activate default
```